LIMITED DATA is a flag that the cold-start interview skill in Anthropic's legal-clinic plugin places on a clinic's practice profile when the professor shares fewer than ten documents during setup. The plugin still works with the flag in place, but three commands are weaker. The student onboarding command `/ramp` is thinner, covering commands but not the clinic's specific procedures. `/draft` falls back to state defaults in place of local formatting. `/client-letter` uses generic templates and does not match the clinic's voice.